**If I typo a customer's profile ID when calling Claude, will I get an error back?**

You can't count on one when the call goes through Amazon Bedrock or Vertex AI. A user profile is the record that attributes requests to an end customer, identified by a `uprof_` ID, and on those two platforms a successful response doesn't confirm that the ID you sent matches a profile. A mistyped ID can therefore go unnoticed while the requests keep succeeding.

To avoid typos, use the ID exactly as `POST /v1/user_profiles` returned it, read from your customer record. Bedrock can return a 400 in a different situation: when the ID is sent to a model or endpoint that doesn't take it.